# Troubleshooting: a custom Claude Code shortcut doesn't fire

These entries cover bindings in `~/.claude/keybindings.json` that look correct but don't respond to the keys you press.

**A binding with `cmd`, `command`, `super` or `win` does nothing.** Claude Code can detect this modifier group only when the terminal reports the Super modifier. Terminals that support the Kitty keyboard protocol or xterm's `modifyOtherKeys` mode report it, but most terminals never send it. Rewrite the binding with `ctrl` or `meta` if it needs to work everywhere.

**A capital letter doesn't require Shift.** Key names are parsed without regard to case, so `ctrl+K` is read as `ctrl+k` and `K` as `k`. Name the modifier to get Shift plus a letter: `shift+k`.

**A two-step shortcut ends with a short notice.** A chord is a space-separated sequence of keystrokes, such as `ctrl+k ctrl+s`, which you enter by pressing Ctrl+K, letting go, and pressing Ctrl+S. The notice appears when more than 3 seconds pass between one keystroke and the next, because Claude Code then cancels the chord. Start again and press the next key sooner.

**Ctrl shortcuts fail while a Cyrillic or other non-Latin layout is active.** The result depends on what the terminal passes along. If it uses the Kitty keyboard protocol and reports the key's US-layout position, Claude Code matches on that position, so Ctrl with the physical W key under a Russian layout triggers `ctrl+w`. If the position isn't reported, Claude Code matches what arrives. An ASCII control code still triggers the Latin shortcut, while a keypress delivered as the Cyrillic character matches no binding at all.